Open-source maintainer Bashir has kept one remote coding task busy for weeks, sending it new work every day. He assumes that steady use will keep its machine alive indefinitely and has let files pile up there.

Activity doesn't keep the VM forever. In an Anthropic-hosted environment, even an active Claude Code cloud session has its VM reclaimed, at most 30 days after that VM was created. This limit is separate from the pause that follows inactivity. When the VM is reclaimed, Bashir can reopen the session from claude.ai/code to get a fresh VM with his conversation history, but files that existed only on the old VM are not restored. Because his session can push to a repository, he asks Claude to commit and push as it goes.